**Briefing for business leaders: Anthropic's four value claims for Claude Cowork**

Claude Cowork is Anthropic's desktop product for agentic knowledge work. Anthropic's guide to deploying Claude across an organization says its value for business leaders appears in four places. The figures and outcomes below are Anthropic's own claims.

**Speed.** Call prep that required thirty minutes of digging through CRM notes, email threads and call recordings takes two, according to the guide. A first-pass contract review that held up a deal for a week gets done the same afternoon.

**Quality.** The guide says Cowork returns finished deliverables and not drafts that need another pass. It cites a financial model with formulas that tie and a competitive teardown with cited sources. Numbers and names come straight from where they are kept, it says, because Cowork pulls directly from systems of record such as Google Drive, Excel, PowerPoint, Slack and Teams.

**Scale.** A skill is a written-down workflow that tells Claude how a team does something. Once a top analyst's method lives in a skill, the guide argues, it "stops being tribal knowledge and becomes organizational infrastructure." Everyone runs the same playbook, which improves consistency, and the playbook compounds as the team refines it.

**Capacity for work that was not being done.** Functional leads tend to see their biggest return here, the guide says. The gain comes less from doing the same work faster than from taking on work that mattered but was never a P0 and that nobody had time for. The examples given are regulatory monitoring across forty jurisdictions, per-account dashboards for sales managers, and a quarterly competitive sweep in marketing.